**What should the user message say in a cache warm-up request? Does it have to look like a real question?**

It doesn't. In a `max_tokens: 0` request that pre-warms the Claude prompt cache, the user message is just a placeholder, and any non-whitespace string works. A single word is enough, as in this Python SDK argument:

```python
messages=[{"role": "user", "content": "warmup"}]
```

The Claude API reads the placeholder during prefill, the stage where the prompt is processed and the cache is written, but never answers it. The response comes back with `content: []`. Avoid a string made only of whitespace, and keep `cache_control` off this message. The marker belongs on the system prompt or tool definitions that real requests share.